**What limits how much retrieved content a model can use**

Retrieval augmented generation (RAG) supplies a model such as Claude with retrieved material from a knowledge base, but the model can make use of only so much of it. How much it can use shapes how good and how effective its responses are, and more room allows the retrieved information to be used better. According to the evaluation in the Claude Cookbook RAG guide of July 2, 2024, the factor that sets this amount is the size of the context window.